A piano technician who codes on weekends is building an agent that looks up serial numbers on makers' websites only. Having picked Managed Agents, he notices that the site limit is marked Beta and is unsure what that means for his API calls.

On Claude Platform, beta headers give access to experimental features and new model capabilities before they become part of the standard API. Web domain restrictions have one required beta header, `managed-agents-2026-04-01`, and it applies to Managed Agents. He sends that header and adds `allowed_domains` with the makers' hosts to the `web_search` and `web_fetch` entries of his agent toolset. There is no second header for the domain lists.

This holds on the Claude API, Claude Platform on AWS, and Claude Models on Google Cloud (Anthropic managed), for all models. The Messages API version of the feature is Available, with no required header listed.